**Some days I get loads done in Claude before running out, and other days my allowance is gone quickly. Isn't a message just a message?**

Messages don't all draw the same amount from your Claude usage limit, the budget for how much you can use Claude over a period of time. Several factors affect consumption, including how long and how complex your conversations are, which features you use, which Claude model you're chatting with, and the effort level you've selected. Two days with similar message counts can therefore use different shares of your allowance. When usage runs down faster than you expected, compare those four things between the days: conversation length and complexity, features, model and effort setting.